Keeping the storage alone isn't the whole plan for a customer who supplies a bucket for their Claude safety data. They should also expect to retain any key and to leave Anthropic's access to the bucket and key in place. The platform serving them can't delete the storage destination after a workspace uses the bucket, and the customer's planning under Enterprise Frontier Safeguards (EFS) should cover all three items.